`403 forbidden` on a QuickDesign MCP tool, according to the troubleshooting guide in the QuickDesign skill, likely means that the tool requires a paid plan or a specific scope. The user's account does not have that entitlement. The guide notes that the situation is the same as in the `quickdesign` command-line interface, so the restriction is not particular to reaching QuickDesign through the MCP connector in claude.ai.